# Pairing session: wiring resumable batches into a Go service

Tomasz and Ines spent an afternoon adding Resumable Messages to a Go service that sends `claude-haiku-5-5` requests through the Claude Message Batches API. The feature is in beta and lets a request pause mid-turn and return a token.

Ines began by putting the switch on the batch. Tomasz pointed out that it belongs to each request. The batch level takes the `resumption-2026-10-08` beta header, on every batch created, and SDK users call the beta batch methods for that. The request level takes this entry in `params`, for any request that might need resuming:

```json
"resumption": { "type": "enabled" }
```

Next, Ines ported a result reader from the team's PHP service, and the names didn't match. PHP and Java read `stopDetails`, then `resumption`, `token` and `content`. Go and C# capitalize all four: `StopDetails`, `Resumption`, `Token` and `Content`.

"I want to know how large a turn has grown before I resubmit it," Ines said, "but I don't want to burn the token finding out." Tomasz said there was no such risk. The token counting endpoint accepts `resumption` and leaves the token usable. He added that the figure it returns covers the incomplete block too.

Her last question concerned context editing, which the service already used. She had assumed that a resumed request would get a new round of edits straight away. It doesn't: with an `available` token, the request repeats the edits from earlier in the turn, and new ones come only after a server tool result. They wrote their tests to expect identical edits on resumed requests that had no server tool result.